People outside a field often misjudge who the typical customer is, what a standard case looks like, or which tool practitioners really use, and an AI model can inherit such defaults from training data. To find out whether it has, keep the assumption unstated and pose an indirect question, such as requesting a description of the typical customer. Record what the answer takes to be normal. In Claude Academy's AI Capabilities and Limitations course, this technique is the default assumptions probe.